`@zoom/meetingsdk-react-native` is a wrapper around the native Zoom Meeting SDK for iOS and Android, and it does not bundle the native iOS/Android Meeting SDK artifacts for all workflows. That warning comes from the Meeting SDK React Native setup guide in the partner-built Zoom plugin for Claude (GitHub repository anthropics/knowledge-work-plugins). The guide follows it with an instruction to keep the wrapper version and the native Meeting SDK versions aligned.